**Q: My company has an internal 800-page financial document. Claude is trained on tons of finance material, so can I just call the Claude API and ask, "What risk factors does this company have?"**

No. A private document is unknown to Claude, which has no idea what its Executive Summary or Risk Factors sections say. To get specific answers, your application has to deliver the relevant information in the prompt together with the question.

That creates a second problem, because a prompt can only include so much text. You have two options. One is to extract all the text and place it in the prompt, which may exceed the hard length limit. The other is Retrieval Augmented Generation (RAG), which splits the document into chunks and sends only the ones relevant to the question.